**Does schema size matter when deciding on tool search, or just how many tools I have?**

*Our JSON schemas are long. Together the tool definitions come to roughly 16k tokens per Claude API request.*

Size counts as a signal of its own. Once tool definitions consume more than 10k tokens, the tool search tool is recommended, and 16k is past that mark. With tool search, Claude looks through your catalog and loads just the definitions a request needs instead of all of them up front.

Two situations point the other way. Standard tool calling fits better when the definitions are small, meaning less than 100 tokens in total, or when every tool is used in every request. Check the second condition for your workload: if each request calls all your tools, stay with standard tool calling.